# Worked example: what the Claude prompt cache holds during tool use with thinking

This trace follows three Claude Messages API requests with thinking enabled. Thinking blocks contain Claude's reasoning, and `cache=True` is shorthand for a block marked as a cache breakpoint.

```text
Request 1: User: "What's the weather in Paris?"
Response: [thinking_block_1] + [tool_use block 1]

Request 2:
User: ["What's the weather in Paris?"],
Assistant: [thinking_block_1] + [tool_use block 1],
User: [tool_result_1, cache=True]
Response: [thinking_block_2] + [text block 2]

Request 3:
User: ["What's the weather in Paris?"],
Assistant: [thinking_block_1] + [tool_use block 1],
User: [tool_result_1, cache=True],
Assistant: [thinking_block_2] + [text block 2],
User: [Text response, cache=True]
```

**After Request 2**, the cache holds four items: the user's question, `thinking_block_1`, `tool_use block 1` and `tool_result_1`. It does not hold `thinking_block_2` or `text block 2`, because a request caches what it sends, not what Claude generates in reply.

Notice that `thinking_block_1` has no marker. Thinking blocks cannot be marked with `cache_control`, yet they are cached as part of the request content in follow-up calls with tool results. This caching behavior occurs even without explicit markers. A user message that contains only tool results, like the last one in Request 2, keeps the cache valid.

**Request 3** adds ordinary user text, and the outcome depends on the model:

- Claude Opus 4.5 and later Opus models, Claude Sonnet 4.6 and later Sonnet models, Claude Haiku 5.5, and every Claude Fable and Claude Mythos model keep the earlier thinking by default. It remains in the cached prefix, and the cache stays valid.
- Other models, such as Claude Haiku 4.5, remove all previous thinking blocks from context at this point and invalidate the cache.